**Five mistaken beliefs about operating an MCP tunnel**

Each claim below is wrong for a Docker Compose deployment of MCP tunnels on Claude Platform (research preview). "Programmatic access" means the `setup` service authenticates through Workload Identity Federation; the "manual flow" has no `setup` service.

*"Exporting `TUNNEL_TOKEN` once is enough."* The compose file supplies no default and looks for the variable in the host environment. Every fresh shell needs the export, and so does a rebooted host. Use `$(sudo cat data/tunnel-token)` with programmatic access, or the token copied from the Claude Console in the manual flow.

*"I can pass the new `--token-version` on the command line."* Change it in `docker-compose.yaml`. Stored there, the new number carries over to later runs of the setup component.

*"The identity token from install day still works, and I must revoke an API token when done."* The OIDC JWT used at install will have expired. Programmatic token rotation needs a newly minted one in `ANTHROPIC_IDENTITY_TOKEN`, plus `ANTHROPIC_FEDERATION_RULE_ID` (`fdrl_...`) and `ANTHROPIC_ORGANIZATION_ID`. Workload Identity Federation leaves no API token to revoke.

*"A scheduled `renew-cert` job must reissue the certificate on every run."* With `--renew-before=720h`, the command does nothing as long as the server certificate has more than 30 days left, which makes a fixed schedule safe:

```bash
docker compose run --rm setup renew-cert --output=dir:/data --renew-before=720h
```

*"The proxy must be restarted after renewal."* It polls the path set in `tls.cert_file` and reloads the certificate by itself. That holds for renewal by the setup component and for renewal by hand with `openssl`.